**What the Claude app for Slack does with an @Claude mention**

The Claude app for Slack, as Anthropic described it on December 8, 2025, routes coding tasks to Claude Code automatically. When a user mentions @Claude in Slack, Claude reviews the message to determine whether it is a coding task. If it is, a new Claude Code session is created automatically. A user can also manually tell Claude to handle a request as a coding task.